**If I attach `AnthropicLimitedAccess` for Claude Platform on AWS, can the role request web identity tokens for anything it wants?**

Not through that policy. `AnthropicLimitedAccess`, `AnthropicFullAccess`, and `AnthropicReadOnlyAccess` allow `sts:GetWebIdentityToken` under two conditions that must both hold. The call has to be made by the Claude Platform on AWS gateway, and it has to name one of Anthropic's two audiences: `https://api.anthropic.com` or `https://platform.claude.com`.

A custom policy can impose the same limits with this statement:

```json
{
  "Effect": "Allow",
  "Action": "sts:GetWebIdentityToken",
  "Resource": "*",
  "Condition": {
    "ForAnyValue:StringEquals": {
      "sts:IdentityTokenAudience": [
        "https://api.anthropic.com",
        "https://platform.claude.com"
      ]
    },
    "StringEquals": {
      "aws:CalledViaLast": "aws-external-anthropic.amazonaws.com"
    }
  }
}
```

That custom policy must also allow `sts:TagGetWebIdentityToken`, since callers need both STS actions.